**Worked example: moving a TypeScript async-tools agent to beta types**

A coding agent written with the Claude TypeScript SDK has a `run_tests` tool that takes minutes. It uses async tools on the Messages API: the test call is answered immediately as still running, and the outcome follows in a later message. The wait tool is declared so that Claude can signal that it has nothing to do or say until the outcome arrives. The relevant lines are these:

```typescript
const client = new Anthropic({ maxRetries: 10 });

const tools: Anthropic.ToolUnion[] = [
  { type: "wait_20261101", name: "wait", max_wait_seconds: 600 },
];

function runningResult(id: string): Anthropic.ToolResultBlockParam {
  return { type: "tool_result", tool_use_id: id, content: "The tests are still running.", status: "running" };
}
```

The `run_tests` definition is omitted here. The client retries up to 10 times, and one wait lasts at most 600 seconds.

Now the team adopts a beta feature, so requests switch to `client.beta.messages.create` with that feature's header. Because the TypeScript beta types also know `status` and the wait tool, the object literals survive unchanged and only the annotations differ:

```typescript
const tools: Anthropic.Beta.BetaToolUnion[] = [
  { type: "wait_20261101", name: "wait", max_wait_seconds: 600 },
];

function runningResult(id: string): Anthropic.Beta.BetaToolResultBlockParam {
  return { type: "tool_result", tool_use_id: id, content: "The tests are still running.", status: "running" };
}
```

Elsewhere in the file, messages are typed as `Anthropic.Beta.BetaMessageParam` and response blocks as `Anthropic.Beta.BetaContentBlock`.

A Python port makes the same move, since its beta types cover `status` and the wait tool as well:

```python
from anthropic.types.beta import BetaContentBlock, BetaMessageParam, BetaToolResultBlockParam, BetaToolUnionParam
```

These four names take over from `ContentBlock`, `MessageParam`, `ToolResultBlockParam` and `ToolUnionParam`, which come from `anthropic.types`.